**Q: Which settings govern what Claude Code does without asking first?**

It depends on how much room developers should keep. Anthropic's enterprise guide to securing coding agents (November 23, 2026) gives two configurations.

In the baseline one, admins set managed deny and ask rules, and developers add their own allow rules.

In the locked one, only the admin's rules and hooks apply, and bypass mode is off. (A hook is a script, HTTP endpoint or MCP tool that Claude Code runs automatically at a fixed point in a session.) Three settings produce the locked configuration: `allowManagedPermissionRulesOnly`, `allowManagedHooksOnly` and `permissions.disableBypassPermissionsMode`.